`container` and `mcp_servers` are the extras that a follow-up request can need after a mixed `tool_use` response in the Claude Messages API, meaning a response with client tool calls and a server tool still waiting to run. If the response has a `container`, return its ID, as in container reuse for the code execution tool. If the waiting block has the type `mcp_tool_use`, repeat the `mcp_servers` value from the earlier request.